The managing partner of an architecture studio wants all of the staff's work with Claude in Slack to happen in shared channels, so that teammates can learn from each other's requests. So far she has only posted a reminder asking people not to message Claude privately, and few follow it.

Claude Tag, which brings Claude into Slack on Team and Enterprise plans, lets an Owner of the Claude organization turn off direct messages (DMs) for the whole organization. If she holds the Owner role she can do it herself; otherwise she asks whoever does.

It helps to know what differs between the two places. A one-to-one DM from a member with a connected account runs on that member's own claude.ai account. Channel work stays visible to the channel and bills to the organization's usage balance.